**Q: I'd love to see how the agent in the riv2025-long-horizon-coding-agent-demo knows what app to build. Where do its instructions and the app spec live?**

They are in the `prompts/` directory, which is baked into the Docker image at build time. At its top level are `system_prompt.txt`, the base system prompt for all projects, a general `DEBUGGING_GUIDE.md`, and `FRONTEND_AESTHETICS_GUIDE.md`, which covers UI design anti-patterns.

Files specific to Canopy, the app that the agent builds, are in `prompts/canopy/`. `BUILD_PLAN.md` is the full app specification, which ONBOARDING.md calls the "brief". `EXAMPLE_TEST.txt` gives test patterns to follow, and the folder has its own `DEBUGGING_GUIDE.md` with Canopy debugging tips and its own `system_prompt.txt` with Canopy prompt additions. The repository is archived and kept for reference.